**The advice was a few paragraphs, but its iteration shows about 1,600 output tokens. Normal?**

*Feels like a lot for such a short plan, and I'm wondering whether this pattern is really cheaper.*

That figure is within the usual range. A response from the advisor tool (beta on the Messages API) typically has 400 to 700 tokens of text, and 1,400 to 1,800 tokens in total once the advisor model's thinking is counted. Those tokens are billed at the advisor model's rates and appear in the `advisor_message` entry of `usage.iterations`.

The savings come from the division of work. The advisor supplies a plan or course correction and doesn't generate your full final output. The faster executor model writes that output at its lower rate.